Some people would rather turn on Claude's screen control from a graphical settings page than enable the `computer-use` MCP server with `/mcp` in a terminal. They can have the same app-controlling capability that the Claude Code CLI provides on macOS, and on Windows as well. The option that fits them is computer use in the Desktop app, enabled with a toggle in Settings.